**Can I just copy my Messages API web search settings, `max_uses` included, into a Claude Managed Agents agent?**

Not all of them. Three Messages API fields are unavailable for the `web_search` and `web_fetch` tools in Claude Managed Agents (beta): `max_uses`, `citations`, and `cache_control`. Leave them out when you port the configuration. In Java and PHP code, look for `maxUses`, `citations` and `cacheControl`; in C# and Go, `MaxUses`, `Citations` and `CacheControl`.

The fields that do carry over are `allowed_domains`, `blocked_domains`, `max_content_tokens`, and `user_location`. Those are set once on the `web_search` and `web_fetch` entries in the agent toolset's `configs` array.